**`additionalContext` from `PreToolUse` hooks in Claude Code**

`additionalContext` is a value that `PreToolUse` hooks became able to return in Claude Code 2.1.9, released January 16, 2026. What the hook returned under that name went to the model. The addition gave hooks on the `PreToolUse` event a supported way to hand extra context to the model.